**Review comments on an `mcp_oauth` credential for a Claude Managed Agents vault**

A teammate submitted this credential, intended for a vault (the store where Anthropic keeps secrets for Managed Agents sessions). It should let a long-running agent use Notion's MCP server, and the team's OAuth client is confidential, meaning it has a client secret.

```json
{
  "display_name": "Notion (research team)",
  "auth": {
    "type": "mcp_oauth",
    "mcp_server_url": "https://mcp.notion.com/mcp",
    "access_token": "<current access token>",
    "expires_at": "2026-04-02T14:00:00Z"
  }
}
```

**What is right.** The outer shape is correct: a `display_name`, plus an `auth` object with `type`, `mcp_server_url`, `access_token` and the `expires_at` timestamp. The `refresh` block is optional, so the credential is valid as written.

**What it costs.** Without `refresh`, nothing renews the token. The agent works until the token expires and then loses the MCP server. That form is meant for someone who holds an access token alone with no refresh capability. This team received a refresh token when it followed the MCP server's own instructions for obtaining initial tokens, a step that is always yours to perform.

**Requested change.** Add this inside `auth`:

```json
"refresh": {
  "refresh_token": "<refresh token>",
  "client_id": "<your OAuth client_id>",
  "token_endpoint": "https://api.notion.com/v1/oauth/token",
  "token_endpoint_auth": { "type": "client_secret_basic", "client_secret": "..." }
}
```

Anthropic will then post the `refresh_token` grant to `token_endpoint` automatically.

**One thing to confirm.** `client_secret_basic` sends the secret through HTTP Basic auth. If the token endpoint expects it in the request body, use `client_secret_post` with the same `client_secret` field. The value `{ "type": "none" }` would be wrong here, since it describes a public client with no secret.